# Decision guide: 502s, 504s and hangs on the Claude apps gateway

An upstream is the model provider the gateway forwards requests to. Ask these questions in order.

**Does every Amazon Bedrock request return 502 with `Could not load credentials from any providers`?** On EC2, the default IMDSv2 hop limit of 1 blocks the container's instance-metadata request. Raise it here or in the launch template:

```bash
aws ec2 modify-instance-metadata-options --instance-id <id> --http-put-response-hop-limit 2
```

Every container on the instance is affected, so prefer ECS task roles where available, or use a dedicated gateway instance.

**Did failures begin with an upgrade to v2.1.354 or later?** Look for `all upstreams failed`, for example after `ECONNRESET` or `EPROTO: The TLS handshake failed`. These versions use a P-384 TLS key exchange in place of X25519, and an upstream or proxy is closing or ignoring the connections. This environment variable restores X25519:

```bash
CLAUDE_GATEWAY_KEY_EXCHANGES=X25519MLKEM768:X25519:P-256:P-384:MLKEM1024
```

**Is it only at peak load, with a healthy upstream?** A warning containing `client requests are open` means a replica holds more requests than it sends upstream at once. Add replicas or raise each replica's concurrent upstream request limit.

**Is it only on turns with a long thinking pause?** Claude Code ended a stream that carried nothing but keepalive pings after its first response event. The proxy in front of the gateway logs one or two long requests:

- On upstreams other than `provider: anthropic`, each lasts about 12.5 minutes, followed by a run of `504` errors.
- On `provider: anthropic`, each lasts about 20 minutes, followed by `502` or `504`. Claude Code re-sent the request without streaming, and each reply outlasted `timeouts.upstream_ttfb_ms` or the proxy's timeout.

Both cases call for raising `CLAUDE_STREAM_IDLE_TIMEOUT_MS` for developers.